**The `tools` field of a Claude Code plugin agent**

`tools` is an optional frontmatter field that restricts a Claude Code plugin agent to specific tools. Its value is an array of tool names. If the field is omitted, the agent has access to all tools. The plugin-dev agent-development skill recommends limiting the list to the minimum the agent needs, citing the principle of least privilege.

```yaml
tools: ["Read", "Write", "Grep", "Bash"]
```